Named `send_to_user`, the example send-to-user tool for long, asynchronous Claude Fable 5 agents takes an object with a single required string property, `message`:

```json
{
  "name": "send_to_user",
  "description": "Display a message directly to the user. Use this for progress updates, partial results, or content the user must see exactly as written before the task finishes.",
  "input_schema": {
    "type": "object",
    "properties": {
      "message": {
        "type": "string",
        "description": "The content to display to the user."
      }
    },
    "required": ["message"]
  }
}
```

Supplying this JSON is only part of the setup. Claude Fable 5 rarely calls the tool unless the system prompt also contains an instruction telling it to do so.